Why is a prompt still visible in a claude.ai conversation after the organization's policy blocked it? Blocking and retention are separate matters: each Claude product stores messages under its own retention rules, even rejected ones. What the block did was keep the request from the model and add a record to the organization's Activity Feed. This is how a deny verdict works in Inference hooks, where a Claude Enterprise organization's AI security server allows or denies each governed request.